**Q: My local MCP server starts fine when I launch Claude Code from one folder and fails from others. The config points at `./server.js`. Also, do I need a full path for `npx`?**

The relative path is the cause. When an MCP server's `command` or `args` uses a relative file path, Claude Code can fail to start the server from some directories. Replace `./server.js` with the script's absolute path, for example `/home/sam/tools/server.js`, and do the same for any other local script in the entry.

You can leave `npx` as it is. Executables on your `PATH`, such as `npx` or `uvx`, work as-is, so absolute paths are needed only for local scripts.